Shop owners using a bicycle-repair estimate tool keep seeing a red "agent crashed" banner, yet every estimate comes out fine. The banner appears just after the lead agent asks a second model for guidance, and again when the app tidies away finished helpers.

The banner is wired to `session.thread_status_terminated`, which in Claude Managed Agents (beta) doesn't always signal failure. An unrecoverable error is one cause. The event is also sent when a thread was archived, as with this request:

```
POST /v1/sessions/{sid}/threads/{tid}/archive
```

It is sent as well when an advisor consultation ends. The advisor is a model the primary thread consults mid-turn, and the consultation has its own thread.

The app can use the event's `session_thread_id` to skip threads it archived itself, and retrieve the thread to check others: an advisor thread's `agent` has the form `{"type": "advisor", "model": ...}`.